`small-business/shared/absent-is-not-zero.md` is a file in the Small Business plugin of Anthropic's knowledge-work-plugins repository on GitHub. It describes what it calls "the single most common way these skills produce a confident wrong answer." A field comes back empty, zero, truncated or untracked, and the skill treats that as a fact about the business when it is really a fact about the data. The answer looks clean and confident, but it errs in the direction that hides the problem. The file calls this the worst direction, because nothing looks like it needs checking.